**Decommissioning a Bundle's repo access from the CLI: is clearing enough?**

Clearing empties the lists but may not end all access. In the Claude Tag API (beta, Claude Enterprise organizations only), Update Bundle Repositories clears a list when it receives an empty list or `null`. Use your client's empty list. In the CLI, that's `--repository '[]'` for write access and `--read-only-repository '[]'` for read-only. Elsewhere it's `[]`, with `[]string{}` in Go and `List.of()` in Java.

Some access survives. Another Bundle can still grant a session the repository, and running sessions keep what they already copied. The Bundle also keeps access that reads don't list, such as to a personal account's repositories. Change that unlisted access in claude.ai.